After a game studio reorganized its credentials, the developer of its PHP patch-notes generator received a personal API key scoped to the whole organization. She now has to tell the Claude API which workspace each request belongs to and doesn't know where that information goes.

It goes in a request header. When the Anthropic PHP SDK authenticates with a personal or service account key that is scoped to the organization, the workspace ID is set in the `anthropic-workspace-id` header. The rule applies equally to her personal key and to a service account key with organization scope. The SDK has a per-request option for selecting the workspace, so the choice can be made on each call.

An API key is also not her only route. Workload Identity Federation is among the authentication options available to the PHP SDK.